`cma-dispatcher-tls` and `cma-dispatcher-ca` hold the TLS material for the Claude Managed Agents sandbox dispatcher on Kubernetes. One self-signed certificate acts as its own CA: the dispatcher serves it from the Secret, and sandboxes trust it through the ConfigMap. Its name must be the Service address inside the namespace.

```sh
openssl req -x509 -newkey ec -pkeyopt ec_paramgen_curve:P-256 -nodes -days 825 \
  -subj "/CN=cma-dispatcher.cma.svc" \
  -addext "subjectAltName=DNS:cma-dispatcher.cma.svc" \
  -keyout tls.key -out tls.crt
kubectl -n cma create secret tls cma-dispatcher-tls --cert=tls.crt --key=tls.key \
  --dry-run=client -o yaml | kubectl apply -f -
kubectl -n cma create configmap cma-dispatcher-ca --from-file=ca.crt=tls.crt \
  --dry-run=client -o yaml | kubectl apply -f -
```